# How to Advertise the MCP Apps Extension from an MCP Client

Extensions are optional features beyond the core Model Context Protocol (MCP). In revision `2026-07-28`, clients and servers negotiate them through capabilities. These steps cover a client that supports the MCP Apps extension.

1. **Use the extension's full identifier.** MCP Apps is identified as `io.modelcontextprotocol/ui`. Extension identifiers MUST follow the `_meta` key naming rules, and the prefix is mandatory.

2. **Place it in the `extensions` map.** The `extensions` field of capabilities maps each identifier to a settings object for that extension. A client carries its capabilities in `_meta`, under `io.modelcontextprotocol/clientCapabilities`.

3. **Fill in the settings object.** Each extension specifies the schema of its own settings. An empty object signals support with no additional settings. The MCP Apps advertisement below supplies a `mimeTypes` list:

```json
{
  "_meta": {
    "io.modelcontextprotocol/clientCapabilities": {
      "extensions": {
        "io.modelcontextprotocol/ui": {
          "mimeTypes": ["text/html;profile=mcp-app"]
        }
      }
    }
  }
}
```

4. **Plan for a server that lacks the extension.** Support can be one-sided. When one party supports an extension and the other does not, the supporting party MUST either revert to core protocol behavior or reject the request with an appropriate error. If your client supports MCP Apps and the server does not, that duty falls on your client. Extensions SHOULD document their expected fallback behavior, so check what the extension describes before you choose between the two options.